Ninety minutes into an outage of its Amazon S3 bucket, the on-call engineer for a fitness-coaching app plans to fix it quietly and let the missed data catch up on its own. The bucket receives Sealed Safety Data as customer-owned storage for Enterprise Frontier Safeguards (EFS), a Claude Platform feature in beta.

A quiet fix leaves out a required step. Once Anthropic has been unable to write for more than about an hour, the engineer should:

1. Tell the Anthropic account team at once.
2. Restore the bucket as soon as possible.
3. Tell the account team again when the bucket works.

The messages matter because restoring the bucket isn't the end of the job. Anthropic has to run a recovery afterward, and that recovery isn't guaranteed to succeed.